Task budgets are the beta Claude Platform mechanism for handing Claude Haiku 5.5 an explicit budget during an agentic loop. They are relevant to migration because Claude Haiku 5.5 differs from Claude Haiku 4.5 in one related respect: context awareness tags aren't injected. A developer who wants the model to work against a stated budget sets one through task budgets, keeping in mind the feature's beta status.